The send-now key in Claude Code is ctrl+enter, and version 2.1.286 changed what it does to running commands in two cases. In a subagent's view, it moves the subagent's running command to the background so that the user's message is read right away. For a skill's own shell command, it moves the command to the background instead of ending it.